**The header missing from a finished request body**

A developer building a podcast-research tool has written a Messages API request that points Claude at a remote transcript server. The body has `mcp_servers` and a matching `mcp_toolset` in `tools`, and a reviewer asks whether anything else is required. The tool runs on the Claude API today and will also run on Claude Models on Google Cloud (Anthropic managed).

The request uses the MCP connector, the feature for calling tools on remote Model Context Protocol servers, and it still needs a beta header. Beta headers give access to experimental features before they join the standard API. On both of the developer's platforms, the Messages API accepts any one of these values:

- `mcp-client-2026-11-21`
- `mcp-client-2026-09-15`
- `mcp-client-2025-11-20`

The developer picks one and sends it with each connector request. The older `mcp-client-2025-04-04` header is deprecated.